**Q: Mobile QA across lots of devices with two people: how does Juno handle it?**

Mobile testing is the hardest part for Juno's two-person team, given the long list of devices and screen sizes to cover. The team behind the chronic illness health assistant connects Claude Code through the Model Context Protocol (MCP) to mobile simulators that run in the cloud around the clock. When a bug appears, Claude Code reproduces it across devices, applies a fix, runs CI/CD checks with a Claude Code review, and confirms the fix before it ships.